`toolrunner.NewBetaToolFromJSONSchema` defines a runnable tool for the beta tool runner in the Claude API's Go SDK. It takes three arguments (a name, a description, and a handler function) and returns two values: the tool and an error.

```go
searchDocuments, err := toolrunner.NewBetaToolFromJSONSchema(
	"search_documents",
	"Search documents for relevant information.",
	func(ctx context.Context, input SearchDocumentsInput) (anthropic.BetaToolResultBlockParamContentUnion, error) {
		return anthropic.BetaToolResultBlockParamContentUnion{
			OfText: &anthropic.BetaTextBlockParam{Text: "Found: " + input.Query},
		}, nil
	},
)
if err != nil {
	log.Fatal(err)
}
```

The `SearchDocumentsInput` type is the application's own input struct.